# Before and after: a graded Python job on a self-hosted server

A Python SDK script on hosted Claude Managed Agents sends a `user.define_outcome` event so that a grader checks the work against a rubric, and it closes the event stream at the first pause. On a self-hosted Claude Managed Agents server, it changes as follows.

**Connection.** With `ANTHROPIC_BASE_URL` set to the server's address and `ANTHROPIC_API_KEY` set to the server API key, `Anthropic()` calls the self-hosted server. Hosted SDK and CLI examples do the same in that terminal, while hosted cURL examples need `https://api.anthropic.com` replaced with `$ANTHROPIC_BASE_URL`.

**Task.** Outcomes aren't available, and `user.define_outcome` gets a `400` error. The task goes in a `user.message` event.

**Loop.** Closing at any pause, as the first hosted event stream example does, is too early. The loop keeps reading when `stop_reason.type` is `requires_action`, meaning the session paused for a tool call.

```python
import os

from anthropic import Anthropic

client = Anthropic()
session_id = os.environ["SESSION_ID"]

with client.beta.sessions.events.stream(session_id) as stream:
    client.beta.sessions.events.send(
        session_id,
        events=[
            {
                "type": "user.message",
                "content": [
                    {"type": "text", "text": "Write report.md with one heading per test suite."}
                ],
            },
        ],
    )

    for event in stream:
        match event.type:
            case "agent.message":
                for block in event.content:
                    if block.type == "text":
                        print(block.text, end="")
            case "session.error":
                error_message = event.error.message if event.error else "unknown"
                print(f"\n[Error: {error_message}]")
            case "session.status_idle":
                if event.stop_reason.type != "requires_action":
                    break
            case "session.status_terminated":
                break
```

Run it once the session is idle, since an earlier turn's end could stop the loop. Only your code can answer custom tool calls and confirmation requests, and this loop doesn't. It also doesn't reconnect if the server closes the stream after 10 minutes with no events.

**Result.** Files such as `report.md` leave the session through the sandbox's working directory or the Files API.